Custom MCP tunnel images, meaning the versions of `tunnel-gateway` or `tunnel-client` that you build to include your forward proxy's certificate authority (CA) certificate, carry no signature from Anthropic. In Claude Enterprise, the signature check on a tunnel release therefore vouches only for the images that Anthropic published. Keeping the images that you build current is your responsibility.